Kwame ships an MCP client that installs on people's laptops. It has no secret, and after login the browser returns to a small listener on the local machine. He needs a file that describes this app to authorization servers and doesn't know which fields to fill in.

The file is a Client ID Metadata Document (CIMD), the JSON that an MCP client hosts at the HTTPS URL it uses as its `client_id`. An example for a native client with no secret is:

```json
{
  "client_id": "https://app.example.com/oauth/client-metadata.json",
  "client_name": "Example MCP Client",
  "redirect_uris": ["http://127.0.0.1:8090/callback"],
  "application_type": "native",
  "grant_types": ["authorization_code", "refresh_token"],
  "response_types": ["code"],
  "token_endpoint_auth_method": "none"
}
```

`application_type` is `native`, the redirect goes to port 8090 on `127.0.0.1`, and `token_endpoint_auth_method` is `none`. Only `client_id`, `client_name` and `redirect_uris` are required. Kwame substitutes his own values and makes sure `client_id` matches the hosting URL exactly.